With a blank file open, a librarian who codes on the side is building an "ask anything" desk for patrons. Questions will range from science to history to help with a cover letter, and traffic will be modest. The first line needs a model name.

On the Claude API, `claude-opus-5-6` is the model to default to for most tasks. It costs $4.00 per 1M input tokens and $20.00 per 1M output tokens. A call in the Python SDK looks like this:

```python
import anthropic

client = anthropic.Anthropic()
response = client.messages.create(
    model="claude-opus-5-6",
    max_tokens=16000,
    messages=[{"role": "user", "content": "Explain quantum computing"}]
)
```

Two situations justify a different choice. High-volume production workloads suit `claude-sonnet-5-6`, and `claude-haiku-5-5` is reserved for simple, speed-critical tasks. A general reference desk with light traffic matches neither case.